`created_at`, `updated_at` and `last_used_at` are the three RFC 3339 timestamps on a Claude Tag Bundle credential. The first gives the time it was added, the second the time it last changed, and the third the time it was last used. Until the first use, `last_used_at` is `null`, and afterward it can trail the latest use. The fields come back from the Claude Tag API, which is in beta for Claude Enterprise organizations only.